The procedure for moving traffic to a new range is separate from the ordinary update steps of the Claude IP allowlist Admin API (beta). The ordinary steps are to read the list, send the full new list and wait for the change to apply. When the range being replaced is currently in use, the steps for moving traffic to a new range are the ones to follow instead.